**`CLAUDE_CODE_DISABLE_UNKNOWN_MODEL_WINDOW_ENFORCEMENT` in Claude Code**

`CLAUDE_CODE_DISABLE_UNKNOWN_MODEL_WINDOW_ENFORCEMENT`, set to `1`, makes Claude Code skip proactive auto-compaction when it doesn't recognize the model ID, as with an LLM gateway alias. Without the variable, Claude Code compacts at the context window it assumes for that ID. An alternative is `CLAUDE_CODE_MAX_CONTEXT_TOKENS`, which can correct the assumed window instead. The disabling variable requires Claude Code v2.1.223 or later.

```bash
export CLAUDE_CODE_DISABLE_UNKNOWN_MODEL_WINDOW_ENFORCEMENT=1
claude
```